**Adding readable records months after launch**

Back when a wine-pairing assistant launched on Claude Platform, its team connected one bucket for the required encrypted data and nothing else. Now they want safety cases and readable conversations delivered too, and they'd rather not build a second bucket.

Enterprise Frontier Safeguards (EFS, in beta) lets the bucket under **Sealed Safety Data storage** also serve as **Safety Case and Transcript storage** on Claude Platform. You can make that selection when you first save or later, so launching without it closed no doors. The condition depends on the bucket type:

- **Amazon S3:** the bucket must be one that can receive Transcripts and Safety Cases.
- **Google Cloud Storage:** the Data retention page must show that setting.

Transcripts are prompts and responses in readable form and might include requests that never lead to a Safety Case, so review who can read the bucket first.